**Q: Checklist for complex Claude Code hooks?**

The advanced reference of the hook-development skill in the plugin-dev plugin (`anthropics/claude-plugins-official`) lists eight best practices for advanced hooks:

1. Keep hooks independent, with no reliance on execution order.
2. Use timeouts, with limits appropriate to each hook type.
3. Handle errors gracefully and give clear error messages.
4. Document complexity by explaining advanced patterns in the README.
5. Test thoroughly, covering edge cases and failure modes.
6. Monitor performance by tracking hook execution time.
7. Version the configuration by keeping hook configs in version control.
8. Provide escape hatches that let users bypass hooks when needed.